Among the things `ant auth status` prints is the credential source that `ant`, the Claude Platform CLI, selected. That source is one of five types:

- the API key environment variable
- an OAuth sign-in
- federation
- Google Cloud
- a profile

The same output names the active profile (the profile used by any command that doesn't name one), the workspace that the active token is scoped to, and the paths of the configuration directory.